**Q: Our upstream rejects the effort setting. Do I need to strip it in the gateway for Claude Code?**

Not if the error is one Claude Code recognizes. When the upstream provider rejects `output_config.effort` or its `anthropic-beta` value, Claude Code resends the request once without them, and later requests for that model omit them until Claude Code exits. Your LLM gateway needs no change if it forwards the `400` unmodified and the message does one of these:

- names `output_config.effort` alongside `Extra inputs are not permitted`
- says the model doesn't support the effort parameter
- starts with `Unexpected value(s)` and lists `effort-2025-11-24` for the `anthropic-beta` header (v2.1.310 or later)

Developers whose `ANTHROPIC_BETAS` variable lists that value keep getting the `400` and should remove the entry.